Whether a user's computer actually ran a tool call cannot be read from the control events that Anthropic's Compliance API returns in remote session messages. When the server sends that computer a request to perform a call, decline it, or report its outcome, the Control block's `subtype` is `remote_tool_call`. When the server refuses such a request, it is `remote_tool_result`. A single call may produce several of either. Two other values cover permissions: asking to call a tool is `permission_request`, and the reply is `permission_response`.